**I work in sales and keep pinging our lawyers with small questions. Someone mentioned Harvey Intake. What does it actually do with my request?**

Harvey Intake is an artifact, an interactive tool used in Claude, that Harvey built for Anthropic's Claude for Legal gallery. It gives business users one place in Claude to send legal questions and requests. What happens next depends on the question. Routine ones are answered from Legal's own guidance in Harvey. Everything else is routed to a lawyer, and that lawyer's reply comes back to you in Claude.